**How to stop a key that belongs to a non-human identity**

Removing the employee who created the key won't do it. On Claude Platform, a key that acts as a non-human identity keeps working after its creator leaves the organization, and it stops working when that identity is archived. This is the behavior of a service account key, which depends on its service account. The Admin API's service-account endpoints accept only an access token with the `org:admin` scope.